The dropdown in a law-school study tool's admin panel was meant to preview ten Claude project areas. It shows 43, and the one area that the organization started with is missing.

Both symptoms come from how List Workspaces, part of the Admin API, behaves in the Python SDK:

```python
import anthropic

client = anthropic.Anthropic()  # Admin API key in ANTHROPIC_API_KEY

workspaces = client.organization.workspaces.list(limit=10, include_archived=False)
for workspace in workspaces:
    print(f"{workspace.id}: {workspace.name}")
```

Here `limit` sets the page size, not the total. The loop fetches further pages automatically, so it keeps going past ten workspaces. To show only ten, the panel's code has to stop iterating after the tenth item.

The missing entry is the default workspace, which every organization has. List Workspaces includes it only when the request passes `include_default=true`.